**How an in-app survey's end shows up in the compliance feed**

An organization's in-app survey that runs until its end date leaves no closing entry in Anthropic's Compliance API feed (`GET /v1/compliance/activities`). Only an early stop by an organization admin, which halts response collection, is logged, as `claude_survey_closed`. If an admin then erases a closed survey for good, all of its responses go with it, and the entry is `claude_survey_deleted`. The launch, whether the survey opens right away or at a scheduled time, is `claude_survey_created`.